**How Zoom Phone Common Area Scopes Are Organized**

The partner-built Zoom plugin in the anthropics/knowledge-work-plugins repository includes a reference file, `skills/oauth/references/granular-scopes.md`, that maps Zoom API endpoints to granular OAuth scopes. A granular scope is a colon-separated string that an endpoint is listed against, such as `phone:read:common_area:admin`. In the Common Areas group under Zoom Phone, the file gives every endpoint two variants: one that ends in `:admin` and one that ends in `:master`.

Several endpoints in this group share a scope, so the number of distinct scope names is smaller than the number of endpoints. Reading is the first case. "List common areas" and "Get common area details" are both listed against `phone:read:common_area:admin` or `phone:read:common_area:master`.

Writing shows the same sharing. "Add a common area" uses `phone:write:common_area:admin` or `phone:write:common_area:master`, and so does "Generate activation codes for common areas". Listing those codes is separate, however: "List activation codes" takes `phone:read:list_common_area_activation_codes:admin` or `phone:read:list_common_area_activation_codes:master`.

Updating follows the pattern once more. The endpoints "Update common area" and "Update common area pin code" are each paired with `phone:update:common_area:admin` or `phone:update:common_area:master`. Removal has a scope of its own, since "Delete a common area" is listed with `phone:delete:common_area:admin` or `phone:delete:common_area:master`.

Taken together, the resource name `common_area` appears with four actions in the reference: `read`, `write`, `update` and `delete`. Seven endpoints fall under those four scope names, and each name comes in the `:admin` and `:master` forms.